**Do tool definitions and prompt caching still work if I put my Claude requests in a batch?**

They do. The Claude Message Batches API (`POST /v1/messages/batches`) runs Messages API requests asynchronously, and most Messages API features are available inside those requests, including tools, caching and vision. A request that defines tools, uses caching or includes images can go into a batch with those features intact.

"Most" has a short list of exceptions. A batch request can't set `stream`, `speed` or `fallbacks`, can't use `max_tokens: 0`, and can't use async tools, meaning the wait tool or a `status` on a `tool_result`. Check your tool setup against that last item before submitting.